**Q: Is there an API that tells me which connectors people in my organization actually use? I'd rather not ask every team by hand.**

Yes. The Claude API has a Get Connector Usage endpoint, `GET /v1/organizations/analytics/connectors`. It returns your organization's usage metrics per connector for a given day, sorted by connector name. Results use cursor-based pagination, so a long list arrives over several pages.

Two conditions apply. The organization must be on a Claude Enterprise plan, and the API key that you call it with needs the `read:analytics` scope.

```
GET /v1/organizations/analytics/connectors?date=2026-06-01
```

That request asks for connector usage on June 1, 2026, measured as a UTC day.